**New to this, sorry. When the coding agent builds Canopy, is the app just empty at first, or is there fake content to click around in?**

The plan calls for fake content. The Canopy build plan, `prompts/canopy/BUILD_PLAN.md` in Anthropic's archived riv2025-long-horizon-coding-agent-demo repository, tells the coding agent to create a seed data function, meaning code that fills the project management app with sample records. The stated purpose is to help during development and for demos. The function should generate 1-2 sample projects, 3-5 users for the assignee dropdown, and 10-15 issues per project with varied attributes. It should also produce 2-3 sprints covering past, current and future, several labels and components, some epics (large bodies of work) with linked child issues, and activity log entries.